# How to Get a Zoom Meeting SDK for Windows Project to Compile

These steps follow the zoom-meeting-sdk-windows skill, part of the partner-built Zoom plugin in Anthropic's knowledge-work-plugins repository. They apply to C++ projects built against the Zoom Meeting SDK for Windows, and the skill's documents are based on SDK v6.7.2.26830.

**Step 1: Fix the include order.** The skill calls this critical. `<windows.h>` must be first and `<cstdint>` must be second. The SDK headers follow in a specific order, for which the skill refers readers to its Build Errors Guide.

```cpp
#include <windows.h>
#include <cstdint>
```

**Step 2: Account for the header dependency bugs.** The skill reports three:

- The SDK headers lack `#include <cstdint>`.
- `meeting_participants_ctrl_interface.h` doesn't include `meeting_audio_interface.h`.
- `rawdata_renderer_interface.h` only forward-declares `YUVRawDataI420`, so it names the type without supplying its definition.

**Step 3: Implement every virtual method.** According to the skill, all virtual methods of an SDK interface must be implemented, and that includes the WIN32-conditional ones. If the build stops with an abstract class error, go to the skill's Interface Methods reference, which lists the required virtual methods.

**Step 4: Check the count against your SDK version.** For v6.7.2, the skill states that 6 auth methods plus 9 meeting methods are required. It also warns that different versions have different requirements, so those numbers can't be assumed for another release. On a different version, the skill suggests verifying the required methods with this command:

```bash
grep "= 0" SDK/x64/h/*.h
```